A coffee roaster's sales manager wants evidence, before Monday, that Claude can read green-bean inventory from the company's own server. The developer's only evidence so far is a startup message, `relay authenticated`.

For a Claude Enterprise MCP tunnel, that message in the `tunnel-client` log means only that Anthropic accepted the connect token. It doesn't establish that a connection is up now, or that the domain and certificate are correct.

The evidence comes from a test tool call. Have a member of the organization use one of the connector's tools in claude.ai, then run this within 2 minutes (Docker Compose, from the deployment directory):

```bash
docker compose logs --since 2m mcp-proxy | grep "request completed"
```

Pick the line whose `request_host` is the connector's hostname. A `status` of `200` or `202` at the time of the request shows that the tunnel works.